# Worked example: restoring a Claude account with a selfie

Marta is 24 and uses Claude, Anthropic's consumer product. When she set up her account she confirmed that she was 18 or over, as every user must, because Claude is only available to people over 18. Later her account is disabled over indicators of minor activity, which are signs that the user may be a minor.

**Step 1: finding the link.** Marta receives a notification email, and it contains a link for age verification. The check is run by one of Anthropic's third-party providers, Yoti or Persona.

**Step 2: picking a method.** Facial age estimation is among the options she is shown, although options may vary for other users. Her passport is at home, and this method needs no ID document to start. She takes a selfie, and the provider's technology estimates her age from it.

**Step 3: a possible request for ID.** A selfie is not always sufficient. If more information is needed, Marta may be asked for an ID, so she might still have to fetch her passport. In her case the estimate is enough and she passes.

**Step 4: reinstatement.** Accounts are reinstated when the user passes the age verification process, so Marta gets hers back.

**What happens to the selfie.** After her age is checked, the provider deletes the photo along with any biometric information. Had she been asked to upload her passport, the provider would have deleted those document images after the check as well.